Suppose a team wants its agent to answer messages during a long tool call, using the async tools beta in Claude Managed Agents, without moving to the Claude 5 generation. Exactly one earlier model is supported, and it is Claude Opus 4.8. A team that wants a Haiku model also has one option, Claude Haiku 5.5. Platform choice doesn't change either answer, because Claude Platform on AWS, the Claude API, and Claude Models on Google Cloud (Anthropic managed) each support both models.